Back from a month of leave, a privacy program manager wonders whether the next drift check will reread every saved document or only the ones added while she was away.

In sweep mode, the policy-monitor skill of Anthropic's privacy-legal plugin (claude-for-legal repository) reads the **Last policy sweep** date under `## Outputs` in its config and scans the files in the outputs folder dated after it. If no date is recorded, it scans everything and notes "First sweep — scanning all outputs." If the folder is empty or holds nothing new, it reports: "No new outputs since [last sweep date]. Policy appears current with recent practice. Next scheduled sweep: [date]." After completing the sweep, it sets **Last policy sweep** to today's date in this file, which gives the next run its starting point:

```
~/.claude/plugins/config/claude-for-legal/privacy-legal/CLAUDE.md
```